A workload that outgrows 2 million input tokens per minute (TPM) has passed the default quota of Claude in Amazon Bedrock. Its owner can request as much as 500,000 output TPM and 5 million input TPM without extra approval from Anthropic. If the constraint is the number of calls per minute, AWS Support is the contact for changes, because AWS enforces the requests-per-minute (RPM) limits on the Bedrock side.